**Q: Both Sonnets are still on offer. For a chatbot where cost matters most, which should I pick, Claude Sonnet 4.6 or Claude Sonnet 5.6?**

On price, Claude Sonnet 5.6. Its base rate is $2 per million input tokens and $10 per million output tokens, while the legacy Claude Sonnet 4.6 charges $3 and $15. At identical token counts, a month with 10 million input tokens and 2 million output tokens comes to $40 on Sonnet 5.6 and $60 on Sonnet 4.6.

The lower rate doesn't come with smaller limits. Each model has a 1M-token context window and a 128K-token max output on the synchronous Messages API. Sonnet 5.6 is also the current Sonnet model, and the one that Sonnet 4.6 users should consider migrating to.